**`tool_choice` and the preserved-thinking prefix**

`tool_choice` lies outside the prefix that the Claude API's preserved-thinking check compares. On models such as Claude Fable 5.1 and Opus 5.5+, that prefix is the `system` prompt, the `tools` set and the messages before each thinking block. Setting `tool_choice` to `none` on a replayed request therefore causes no break, and it keeps the model from calling any tool, server-side or the harness's own. The Python replay script `drop_block_probe.py` applies this setting to every request that declares tools.